`compaction_delta` is the delta type that carries the summary when threshold compaction (Claude Messages API, beta) runs during a streamed request. Its summary is in `delta.content`, read defensively as `delta.content or ''`, while a `text_delta` uses `delta.text`. The block itself is detected on `content_block_start`. With the Python SDK:

```python
with client.beta.messages.stream(
    betas=["compact-2026-01-12"],
    model="claude-opus-5-6",
    max_tokens=16000,
    messages=messages,
    context_management={"edits": [{"type": "compact_20260112"}]},
) as stream:
    for event in stream:
        if event.type == "content_block_start":
            if event.content_block.type == "compaction":
                print("Compaction started...")
        elif event.type == "content_block_delta":
            delta = event.delta
            if delta.type == "compaction_delta":
                print(len(delta.content or ''))
            elif delta.type == "text_delta":
                print(delta.text, end="", flush=True)
```